**Our security team wants to run an EDR sensor inside Claude's virtual machine. Will Claude Desktop on 3P pass the corporate proxy to it the way it does for shell commands?**

No. Claude Desktop on 3P gives no proxy settings to an endpoint detection and response (EDR) sensor running in Claude's virtual machine. A proxy pinned with the managed configuration key `egressProxyUrl` or `egressProxyPacUrl` isn't handed to the sensor, and the app doesn't pass along the device's OS proxy settings either. Commands in the sandboxed shell on macOS and Windows do follow the pinned key or the OS settings, but that handling doesn't extend to the sensor, so don't count on the app to route its traffic.